**The gap between an async call and its result**

The call-to-result gap is the stretch of conversation between an async tool call on the Claude API and the result that answers it, and it can be long. It raises the chance that prompt injection, meaning planted text intended to mislead Claude, passes as a tool's result. While the call runs, text in another tool's output can resemble the awaited result, and Claude sometimes accepts it as real. The API cannot prevent this, so applications need to plan for it.